**A login prompt that cannot fix a cloud credential**

Dmitri maintains developer laptops, some of which run an old Claude Code build. A user on Azure reports following a `Please run /login` prompt several times with no change.

Before Claude Code v2.1.273, a 401 or 403 from Microsoft Foundry, or a 403 from Google Cloud's Agent Platform, showed the generic `Please run /login` or `Failed to authenticate` message. That advice can't refresh Azure or Google Cloud credentials, which explains the loop.

On those versions Dmitri should look at the cloud side. For Foundry, that means refreshing the key, token or `az login` session, then checking access to the Foundry resource. For an Agent Platform 403, it means checking IAM roles and whether the model is enabled for the project. From v2.1.273, Claude Code names the provider directly with `Microsoft Foundry authentication failed` or `Google Cloud authentication failed`.